An IT administrator at a logistics company retires an outdated deployment plugin from the internal catalog. Her plan is to message every developer and ask each one to uninstall it by hand, which she expects many will forget.

Claude Code's marketplace file has a switch for this. In `marketplace.json`, the file that defines a plugin marketplace and lists its plugins, she sets the top-level boolean `forceRemoveDeletedPlugins` to `true`:

```json
"forceRemoveDeletedPlugins": true
```

With that value in place, a plugin that she removes from the `plugins` array is uninstalled on users' machines. The field sits beside `name`, `owner`, and `plugins`, not inside an individual plugin entry. This removal comes with exceptions, so she should not assume that it clears the plugin from every machine in every case.